Who decides what Claude Fable 5.2 fast mode costs on Google Cloud? For Claude Models on Google Cloud (Google managed), Google Cloud does, so cost estimates there should use Google Cloud's prices. Enabling the feature involves no such split. Whether an application runs on the Google managed offering or on Claude Models on Google Cloud (Anthropic managed), it requests fast mode for Claude Fable 5.2 with `speed: "fast"`.